The prompt `executive_ppt_prompt`, in the Claude Cookbook's Python notebook "Claude Skills for financial applications" (October 15, 2025), directs Claude's PowerPoint Skill (`pptx`, run with `claude-sonnet-5-5`) slide by slide. It states the slide count, then gives each slide's title, layout, chart type with data values, and bullet text, and closes with design instructions. An excerpt follows.

```text
Create a 4-slide executive presentation for Q4 2024 financial results:
Slide 2 - Financial Highlights:
- Title: "Q4 2024 Performance Highlights"
- Create a two-column layout:
Right side - Column chart showing quarterly revenue:
Q1 2024: $12.5M
Q2 2024: $13.2M
Q3 2024: $13.8M
Q4 2024: $14.5M
```